Files travel in both directions through the bucket chosen under **Safety Case and Transcript storage** on Claude Platform. Anthropic puts in a JSON file requesting an investigation of some messages, along with one Transcript file per message it holds a copy of. After investigating, your team answers with a response file in the same place, and closing the matter is Anthropic's step. Enterprise Frontier Safeguards (beta) calls this request a Safety Case and the storage your Case bucket. Safety Notices about those cases can come from Anthropic too.